**I think my eval runner handles Claude API failures properly, but none came up in the pilot. Just trust it?**

Force one and look. Before the paid run, induce an API error on purpose and read the result row that the runner writes for that case. The row must show `status: error`. If it shows `grade: 0` instead, the runner is recording a failed call as though the app had produced a bad answer, and that needs fixing before the full pass. This induced-error test sits in the minimum pre-run audit for an eval of a Claude-powered app, next to the oracle and null controls that check for ~100% and ~0% scores.